A freelancer wants to wipe a cluttered workspace and start over, but only if everything can be brought back afterward. The export and import scenario (scenario 11) in the Canopy `BUILD_PLAN.md` tests that round trip for Canopy, the JIRA-like app specified in the archived anthropics/riv2025-long-horizon-coding-agent-demo repository.

There are two exports. "Export Project Data" in Project Settings must download a JSON file, whose structure the tester opens and checks. "Export All Data" under Settings > Data Management must download a complete backup. The Import function is then used with a previously exported file, and the data must come in correctly. Clear All Data is guarded by a confirmation and must reset the app to a fresh state. In the last step, the tester imports the backup to restore the data.